The complete example settings file in the Anthropic Sandbox Runtime (srt) README contains a `network` object, a `filesystem` object, an `ignoreViolations` map from command patterns to lists of paths, and four top-level booleans. All four booleans are false in the example, which is reproduced here in full.

```json
{
  "network": {
    "allowedDomains": [
      "github.com",
      "*.github.com",
      "lfs.github.com",
      "api.github.com",
      "npmjs.org",
      "*.npmjs.org"
    ],
    "deniedDomains": ["malicious.com"],
    "allowUnixSockets": ["/var/run/docker.sock"],
    "allowLocalBinding": false
  },
  "filesystem": {
    "denyRead": ["~/.ssh"],
    "allowRead": [],
    "allowWrite": [".", "src/", "test/", "/tmp"],
    "denyWrite": [".env", "config/production.json"]
  },
  "ignoreViolations": {
    "*": ["/usr/bin", "/System"],
    "git push": ["/usr/bin/nc"],
    "npm": ["/private/tmp"]
  },
  "enableWeakerNestedSandbox": false,
  "allowNestedUserNamespaces": false,
  "enableWeakerNetworkIsolation": false,
  "allowAppleEvents": false
}
```